System prompts, tool schemas, memory content, and inline skill files written in a configuration for the Anthropic Terraform provider end up as plain text in two places: Terraform state and plan output. The provider's security guidance is to protect both of them. For the method, it refers users to the "Manage sensitive data" page in HashiCorp's Terraform documentation.